**I cut my request down to one user message plus `thread`, and I still get `thread_unsupported_request` with `inference_hooks`. What's left to remove?**

Only `thread` itself. The value `inference_hooks` in `error.details.unsupported` describes your organization, not the request body: Inference hooks are turned on, and message threads (Claude API beta, header `message-threads-2026-08-12`) don't support organizations with that setting. One other organization-level setting has the same effect. When HIPAA readiness is enabled, the array holds `hipaa`.

Trimming parameters won't clear either error. With one of these settings on, leave `thread` out and send the full conversation, including `system` and `tools`, on each Messages API request.